**Q: I'm getting `cmek_key_disabled` from Claude Platform, but my key shows as enabled. Is the error wrong?**

A disabled key is only one of the causes. This 400 error for customer-managed encryption keys (CMEK) means your key management service refused Anthropic's call. The message reads:

```text
Customer-managed encryption key is disabled or revoked. Re-enable the key to restore access.
```

Go through the possibilities in this order:

1. The key is disabled.
2. Anthropic's access to the key was removed.
3. On AWS KMS, the key policy lists workspaces and omits the one making the request.
4. On AWS KMS, an IP condition blocks Anthropic's outbound IP addresses.

Since yours is enabled, start at the second item and compare the current access with what the CMEK setup page for your service requires.